The reach of a Console Admin API key on Claude Platform is narrow in one way and broad in another. With access to the beta Safety Cases API, it sees the Safety Cases of its own organization and no others, and having a parent organization does not widen that. Outside Safety Cases, the key keeps all the powers that any Console Admin API key has, workspace management being one example.